Late on a release night, Dmitri needs one command he can paste into a runbook so that the on-call engineer can change the description of a warehouse-scheduling agent. His company reaches Claude through AWS.

The Managed Agents Update Agent call on Claude Platform on AWS does this. The command combines a regional host, the beta header, AWS Signature Version 4 signing, a session token and a workspace header:

```bash
curl https://aws-external-anthropic.$AWS_REGION.api.aws/v1/agents/$AGENT_ID \
    -H 'Content-Type: application/json' \
    -H 'anthropic-version: 2026-10-21' \
    -H 'anthropic-beta: managed-agents-2026-04-01' \
    --aws-sigv4 "aws:amz:$AWS_REGION:aws-external-anthropic" \
    --user "$AWS_ACCESS_KEY_ID:$AWS_SECRET_ACCESS_KEY" \
    -H "x-amz-security-token: $AWS_SESSION_TOKEN" \
    -H "anthropic-workspace-id: $ANTHROPIC_AWS_WORKSPACE_ID" \
    -d '{"description": "updated", "version": 1}'
```

Dmitri adds a note beside it: `version` must equal the agent's current version, taken from a create or retrieve response, or the request fails. Fields left out of the body, such as `system`, keep their values.